A roster of everyone in a Claude Enterprise organization and a record for one known person come from two different Admin API reads. The roster arrives newest member first from `GET /v1/organizations/users`. The single record is fetched by ID from `GET /v1/organizations/users/{user_id}`, which the Anthropic Python SDK exposes as `client.organization.users.retrieve(user_id)`. The scope that covers both requests is `read:members`.

```python
import anthropic

client = anthropic.Anthropic()

for user in client.organization.users.list(limit=20):
    print(f"{user.id}: {user.email} ({user.role})")
```